An engineering consultancy is switching Claude Desktop from its existing Amazon setup to token-based access. Mei, who owns the configuration, copies the old settings across and wonders which lines still do anything, since the names all look familiar.

The names match because the Bedrock Mantle provider in Claude Desktop on 3P (third-party inference) reuses the `inferenceBedrock*` key names. Mantle is Amazon Bedrock's Anthropic-native API surface, and only three of those keys apply to it:

- `inferenceBedrockRegion`
- `inferenceBedrockBearerToken`
- `inferenceBedrockBaseUrl`

Five entries in Mei's copy are ignored for Mantle: `inferenceBedrockProfile`, the `inferenceBedrockSso*` keys, `inferenceBedrockAwsDir`, `inferenceBedrockAwsCliPath` and `inferenceBedrockServiceTier`. Her old profile, sign-in and service tier settings will have no effect after the switch. She also needs `inferenceModels`, which Mantle requires.